**Q: Our org has a lot of wallets in Tres Finance. Is the commit skill going to dump every one of them on me when I ask to choose a few?**

Not if the list is long. The tres-data-collection-commit skill, part of the TRES Finance plugin for Claude Code, has Claude present wallets as a numbered plain-text list showing each wallet's name, short address and platform. If there are more than about 25 wallets, Claude shows the first 25 and tells you that you can reply with wallet names, addresses or IDs to narrow down. This listing appears when you choose specific wallets rather than all wallets for the commit, Tres Finance's on-chain data collection.